Before January gets busy, Kwame, who runs a small moving company, wants to know which of his contractors still owe him their tax ID paperwork.

The tax-season-organizer skill in Anthropic's small-business plugin checks this during year-end 1099 prep. For each payee flagged for a 1099, Claude looks in the ledger for a W-9 or EIN and marks one of three statuses:

- ✅ W-9 on file: the EIN or SSN is recorded in the ledger's vendor or contact record.
- ⚠️ Missing: the W-9 is not on file and must be collected before filing.
- ❓ Unknown: the status cannot be determined from the available data.

Every contractor Kwame sees marked Missing is someone he has to collect a W-9 from before the 1099 can be filed.